Whoever can create or change a telemetry destination on Claude Platform on AWS can set up an export that draws on all of the organization's workspaces across all regions, so the permission belongs only with principals trusted with that much telemetry. A workspace ARN cannot narrow it, as the AWS IAM actions are account-scoped and require `Resource: "*"`. Changing a destination (`POST /v1/organizations/telemetry_destinations/{id}`) is `aws-external-anthropic:UpdateAccountTelemetryDestination`, and creating one (`POST /v1/organizations/telemetry_destinations`) is `aws-external-anthropic:CreateAccountTelemetryDestination`.